Holding Claude's tool calls until an AI security server has approved them is part of the default Inference hooks configuration in Claude Enterprise, alongside sending that server every prompt. Tool call checking can't run without prompt checking, so when prompt checks are off, its switch appears off and is locked. Prompts are governed by **Check prompts and tool calls**, and the switch that submits each response's tool calls before they run is **Validate tool calls**. Each starts in the on position.